**Tag lookup for a Claude Code plugin dependency constraint**

A version constraint in a Claude Code plugin's `dependencies` array is a semantic-version range for another plugin that it relies on. Take this entry:

```json
{ "name": "secrets-vault", "version": "~2.1.0" }
```

To resolve the entry against git tags, Claude Code goes to the repository that hosts `secrets-vault` and looks up the highest tag with the `secrets-vault--v` prefix that satisfies `~2.1.0`. The highest match is not guaranteed for every user. When that release doesn't support a user's Claude Code version, the user can get an earlier release, which still satisfies `~2.1.0`.